**Q: Surely an Enterprise Admin API key can't touch plugins that members made for themselves?**

With `write:plugins`, it can delete them. That Plugins API scope allows deleting plugins, and members' personal plugins are included. The same scope uploads plugins and new versions, picks the version that members are served, and changes installation settings, so one key holding it has all of those powers together.

For a tool that only inspects, choose `read:plugins`. It reads plugins and their settings and can download plugin files. A tool that both inspects and changes plugins needs the two scopes side by side, because `write:plugins` doesn't cover the read endpoints.